Workspace Limited Developer is a Claude Platform workspace role that can create and manage API keys and use the API, but faces limits in the Claude Console interface. There, the member cannot open or start sessions, open memory stores, or manage deployments for Claude Managed Agents, and cannot download or delete files on the Files page. The Admin API names this role `workspace_restricted_developer`.